When a call that sets a plugin marketplace's default installation setting fails, it may fail with one of the Claude API's general HTTP errors or with a specific error code. Client code finds that code by reading `error.details.error_code` in the response body. For Update Plugin Marketplace, an endpoint of the Plugins API that only Claude Enterprise organizations can use, the listed code comes with HTTP status 403 and is `sandbox_egress_restricted`.